**Organization-wide versus per-user activity on the Claude Platform**

To see activity across a whole organization over a date range, a caller of the Claude Platform Organization API sends `GET /v1/organizations/analytics/summaries`, the endpoint named Get Activity Summaries. A breakdown by individual user is a different request: it covers a given day rather than a range, its results are paged with cursor-based pagination, and it is made with `GET /v1/organizations/analytics/users`. That second endpoint is called List User Activity.